**EFS bucket notifications exist, but on-call never gets paged**

*I created notifications for `review-cases/` and `review-notices/` on our Enterprise Frontier Safeguards bucket in Google Cloud. I assumed that alone would alert the team. What did I miss?*

You are missing a subscription. For platforms running Enterprise Frontier Safeguards (EFS, in beta) on Claude models on Google Cloud, the bucket notifications publish a message to the Pub/Sub topic `efs-cases` whenever a file under those prefixes is created or updated. That gets the event onto the topic, and alerting is a separate step that you handle. Create a Pub/Sub subscription on `efs-cases` for your ticketing system or on-call tool, and messages about Safety Cases and Safety Notices can then reach your team.